Amara maintains an open-source library and committed a custom list of models to the repository's `.claude/settings.json`, expecting contributors to see it under `/model` in Claude Code. Nobody's menu changed.

The setting she used, `modelPicker` (Claude Code v2.1.242 or later), defines the rows of the `/model` picker, but Claude Code ignores it in project and local settings. This is deliberate: a repository that someone clones can't relabel their picker. Claude Code reads the key only from managed settings, from `--settings`, and from user settings.

A contributor who wants Amara's list can copy it into `~/.claude/settings.json` or pass it with the `--settings` flag. The highest of those three sources that sets the key supplies the whole lineup, and Claude Code never combines lineups from two sources. A contributor therefore sees one source's rows, not a blend of a personal list and an employer's list.